`aws-external-anthropic:RevealAccountComplianceReviewItem` unlocks `GET /v1/compliance/review/items/{id}` on Claude Platform on AWS. Among the IAM actions of the Safety Cases API, which covers review of messages flagged by automated safety monitoring, no other action exposes the prompts and responses of those messages. The grant has account scope and uses `Resource: "*"`, and IAM cannot restrict it to a single workspace or region. Reserve it for principals who can be trusted with every Safety Case and every flagged message in the organization.